If a deployment runs on Claude Platform on AWS or Azure-hosted Microsoft Foundry, no Mythos model is listed there for changing effort partway through a conversation. Outside the Claude API, Google Cloud and Anthropic-hosted Microsoft Foundry, each Mythos version has exactly one further home for this beta. The `bedrock-runtime` offering of Amazon Bedrock takes Claude Mythos 5.2, and the other Amazon Bedrock offering takes Claude Mythos 5.1. The Messages API feature these lists describe is per-message effort.